**Q: Those little numbered markers on html-plan mockups are where reviewers leave their comments, aren't they?**

No. In an html-plan `doc-mock`, a pin is a description only, and readers comment on the mockup itself. `data-ref="name"` makes an element a comment target, and a `doc-pin` with a matching `ref` puts a numbered pin on its corner:

```html
<doc-mock frame="none" w="440"><template>
<span class="btn" data-ref="later">Send later ▾</span></template>
  <doc-pin ref="later" title="New button">Send is unchanged.</doc-pin>
</doc-mock>
```

The `title` states the point in a few words, and the one-sentence body is optional. Position the pin with `anchor="tr|tl|br|bl|r|l|c"` and `offset="dx,dy"`, or use `at="x%,y%"` to place one with no element. Give pins on neighbouring elements different anchors.